# Worked example: reading a streamed thinking block from the Claude API

The following server-sent events come from a streaming request with thinking `display` set to `"summarized"`.

```sse
event: content_block_start
data: {"type":"content_block_start","index":0,"content_block":{"type":"thinking","thinking":"","signature":""}}

event: content_block_delta
data: {"type":"content_block_delta","index":0,"delta":{"type":"thinking_delta","thinking":"Compare both orders, then add tax."}}

event: content_block_delta
data: {"type":"content_block_delta","index":0,"delta":{"type":"signature_delta","signature":"EqQBCgIYAhIM1gbcDa9GJwZA2b..."}}

event: content_block_stop
data: {"type":"content_block_stop","index":0}
```

The first event opens the block with both `thinking` and `signature` blank. A `thinking_delta` then delivers text, a single `signature_delta` follows, and `content_block_stop` ends the block. A `redacted_thinking` block skips this build-up: it is delivered complete inside `content_block_start`, possibly followed by an estimated token count.

The sentence about comparing orders is summary text, because of the `"summarized"` setting. Other settings would change that second event. With `"omitted"`, at least one `thinking_delta` arrives holding an empty string. With `"updates"`, progress update blocks have text while reasoning blocks get an empty string. With `"titles"`, every event that has text holds one thinking title.

The display setting would not alter the signature, which is the same under all of these values. That string is the full thinking, encrypted, and the API later relies on it to check that Claude wrote the block and to recover the reasoning. Store it as received, without decoding it or expecting a particular length.

Real streams are less tidy than this one. Content is processed in batches, so a long piece of thinking text may land between short ones. A blank `thinking_delta` can also occur in a block that has text in its other events, so one empty delta doesn't show that the block is empty.